**Worked Example: Safety Oversight for an Implant Trial**

Suppose a team uses the clinical-trial-protocol skill, from Anthropic's anthropics/healthcare repository, to draft Section 10.6 for a hypothetical Class III implanted device in a large multi-site trial. The reasoning below applies the skill's guidance, and the result would still be a preliminary protocol.

*Risk category.* Under the skill's reading of 21 CFR 812, Significant Risk (SR) covers implants, life-support devices, and devices of substantial diagnostic/therapeutic importance. An implant therefore falls under SR. Its class points the same way, since Class III devices are usually SR and require premarket approval (PMA).

*Filing.* SR status calls for a full investigational device exemption (IDE), with approval from both the FDA and the institutional review board (IRB), investigational labeling, annual FDA reports and safety reports.

*Sequence.* The IDE goes to the FDA for a 30-day review, the IRB approves next, and the study then begins.

*Independent monitoring.* Large multi-site trials are among the cases in which the skill requires a data and safety monitoring board or safety monitoring committee (DSMB/SMC). Mortality/morbidity endpoints, serious toxicities, vulnerable populations, blinding with interim analyses, or NIH funding (risk-based) would also call for one.

*A contrasting case.* Now take a Class II device, which the skill says may be SR or Non-Significant Risk (NSR). If it does not meet the SR criteria, it follows an abbreviated IDE with IRB approval only, though the FDA may audit, and the study starts after IRB approval with an NSR determination. On the 510(k) pathway, the draft would lean on predicate device safety data and justify a similar profile. Were the study low-risk, short and small, internal monitoring by the medical monitor or sponsor could replace a DSMB, with periodic safety review and IRB continuing review. Class I devices are usually exempt unless SR.